An image or video gets indexed by Anthropic's search partners only if the partners' bots have permission to crawl it. A site owner who wants media files kept out of Claude web search can therefore withdraw that permission. The tool for doing so is robots.txt: the owner writes rules that block the media files, and the partners' bots are kept from reaching them. Anthropic lists images and video as the content types that this method covers.